**Q: Our engineering team gets bug reports in Slack all day. Can Claude actually do anything with them, or does it only chat?**

It can do real work on them. Claude Tag, which you address as `@Claude` in Slack, can carry a bug report all the way to a draft pull request, meaning a proposed code change opened for review. For engineering teams the bug workflow has several parts: reproducing the reported issue and fixing it, keeping watch over a bug channel for new reports, digging into a failure to find its root cause, and following a pull request's CI until it turns green. You ask for each of these with a Slack message. The channel needs a code connection such as GitHub so Claude can read the repository and open drafts.